`maxProseWidth` caps how wide the prose in Claude's responses runs in Claude Code, which keeps lines readable in a wide terminal. It requires Claude Code v2.1.282 or later and can go in any settings file (user, project, local, or managed). Paragraphs, headings, lists, and blockquotes wrap within the number of columns you give. Tables and code blocks are the exception and keep the full terminal width.

```json
{
  "maxProseWidth": 80
}
```